**Session object fields, grouped by purpose**

A session in Claude Managed Agents is a running agent instance inside an environment. The API's object for it includes these key fields:

- Identity: `type` (always `"session"`), `id`, `title`.
- State: `status`, one of `idle`, `running`, `rescheduling`, `terminated`.
- Time: `created_at`, `updated_at` and the nullable `archived_at`, all ISO 8601 timestamps.
- Setup: `environment_id`, `agent` (the agent configuration), `resources` (attached files, repos and memory stores).
- Other: `metadata`, `usage`, `stats`, and `budget` (the spend cap, when one was set at creation).